**Q: Title and heading font sizes in Anthropic's pitch-deck skill?**

For the upper levels of an investment banking slide, the pitch-deck skill in Anthropic's financial-services repository lists four typical ranges. The slide title is 40-48pt bold. A subtitle, such as a market definition or slide descriptor, is 18-22pt bold. A section header like "Key Projections" or "Commentary" is 14-16pt in regular weight. A block label, for example "Segments Included" or a "Definition" sidebar, is 12-14pt regular. These ranges are typical values, and the skill says to adjust them based on the specifications of the template being filled in.